Convenience and memory pull in opposite directions when streaming from the Claude API in TypeScript. Accumulating a final message object saves work but takes memory, while iterating over bare events keeps less in memory and leaves the handling to your code. The Anthropic TypeScript SDK offers a call for each preference. Event handlers and accumulation come from `client.messages.stream(...)`. A plain async iterable of events, with no final message built for you, comes from `client.messages.create({ ..., stream: true })`.

```typescript
const client = new Anthropic();

const stream = client.messages.stream({
  model: "claude-opus-5-6",
  max_tokens: 1024,
  messages: [{ role: "user", content: "Describe a tide pool." }]
});
const message = await stream.finalMessage();
```